# Briefing: the "Summarization with Claude" guide in claude-cookbooks

"Summarization with Claude" is a guide kept in the `capabilities/summarization` directory of the GitHub repository anthropics/claude-cookbooks. It explores Claude's ability to summarize and synthesize information from multiple sources, and it does so with various techniques.

**Where it sits.** The parent directory, `capabilities`, collects guides that showcase specific capabilities of Claude. According to `capabilities/README.md`, each guide there explores one capability in depth, discussing potential use cases, prompt engineering techniques to optimize results, and approaches for evaluating Claude's performance. The same directory holds guides on classification, on retrieval-augmented generation (RAG), and on RAG with contextual embeddings.

**What it contains.** The README for the summarization guide lists three items:

| Item | Purpose |
|---|---|
| `guide.ipynb` | Main tutorial notebook |
| `data/` | Data files for examples and testing |
| `evaluation/` | Evaluation scripts |

The tutorial itself is therefore a notebook file, while the data and the evaluation scripts each have a folder of their own.

**How it is evaluated.** Promptfoo is the tool that the scripts in `evaluation/` use. The guide's top-level README does not spell out the evaluation steps. It sends readers to `evaluation/README.md`, a second README inside the evaluation folder of `capabilities/summarization`, for the instructions.